Deciding when to join a chat conversation is something Claude can do itself in tools such as Slack. It follows the discussion and relies on the context available to it, on its memory, and on standing instructions it has received to judge when to take part. This ability belongs to Claude Tag, the Anthropic product in which people can also tag @Claude in a thread to hand it a task.